**Q: My coworker's PR has failing checks. I have write access, so I should be able to summon PR Steward on it myself, right? She keeps her own PR Steward option off.**

Not in this case. When a GitHub pull request belongs to a teammate and that teammate's own PR Steward option is **Off**, the way to start Claude Code's PR Steward is to ask the teammate to comment `@claude steward`. The author's option is what matters here, so the comment should come from her.

Tell her to post it as a new top-level comment with the command at the start. On github.com, she can then look for a 👀 reaction on her comment, followed by the `claude-pr-steward-watching` label on the pull request.